Suppose a user asks questions about a product manual and wants to know which page backs up each answer. Claude API citations give page numbers, starting from page 1, when the manual is supplied as the PDF document type. The API pulls the text out of the file and chunks it sentence by sentence, so the type works best for PDF files with text content. Scans lacking extractable text are the exception, because images can't be cited.